**Q: Does the first request in Zoom's device OAuth flow need my client secret in a Basic auth header?**

Not in the Zoom plugin's example. To start Zoom's Device Authorization Flow, the device POSTs to `https://zoom.us/oauth/devicecode` with only `client_id` in an `application/x-www-form-urlencoded` body. The plugin's code for this step sends no Authorization header:

```javascript
const response = await axios.post(
  'https://zoom.us/oauth/devicecode',
  qs.stringify({
    client_id: process.env.ZOOM_CLIENT_ID
  }),
  {
    headers: {
      'Content-Type': 'application/x-www-form-urlencoded'
    }
  }
);
```

Here `qs` is the `query-string` package. The Client Secret is still a required credential for the flow, but the example uses it later, in the Basic header of the token-polling request.